# Worked example: sending an MCP prompt and an MCP resource to Claude

A Model Context Protocol (MCP) server can offer prompts and resources as well as tools. Suppose one offers a prompt called `my-prompt` and a document at `file:///path/to/doc.txt`, and you want `claude-sonnet-5-6` to work with each. These values arrive as MCP types, and the Anthropic Python SDK's helpers in `anthropic.lib.tools.mcp` convert them to Anthropic API types so that you don't write the mapping by hand. Install them with `pip install anthropic[mcp]` on Python 3.10 or later.

Below, `client` is an `AsyncAnthropic` instance and `mcp_client` is an initialized MCP `ClientSession`.

**The prompt.** `get_prompt` returns an object with a `messages` list. Passing each entry through `mcp_message` yields the `messages` argument:

```py
from anthropic.lib.tools.mcp import mcp_message

prompt = await mcp_client.get_prompt(name="my-prompt")
response = await client.beta.messages.create(
    model="claude-sonnet-5-6",
    max_tokens=1024,
    messages=[mcp_message(m) for m in prompt.messages],
)
```

**The resource.** Read it by URI, convert it with `mcp_resource_to_content`, and place the result in a user message's `content` list next to a text block holding the instruction:

```py
from anthropic.lib.tools.mcp import mcp_resource_to_content

resource = await mcp_client.read_resource(uri="file:///path/to/doc.txt")
response = await client.beta.messages.create(
    model="claude-sonnet-5-6",
    max_tokens=1024,
    messages=[{
        "role": "user",
        "content": [
            mcp_resource_to_content(resource),
            {"type": "text", "text": "Summarize this document"},
        ],
    }],
)
```

The two helpers fill different levels of the request: `mcp_message` produces whole messages, and `mcp_resource_to_content` produces an item inside one message. Both requests go through `client.beta.messages.create`.